**The Claude Code refactoring workflow**

The refactoring workflow in Claude Code updates old code to modern patterns and practices in four steps.

1. Identify legacy code:

```text
find deprecated API usage in our codebase
```

2. Get recommendations:

```text
suggest how to refactor utils.js to use modern JavaScript features
```

3. Apply the changes safely:

```text
refactor utils.js to use ES2024 features while maintaining the same behavior
```

4. Verify the result:

```text
run tests for the refactored code
```

Substitute your own file names and target features when adapting these prompts.